**Why a Go tool handler does not return a plain `string`**

Text produced by a tool has to be wrapped before the beta tool runner in the Anthropic Go SDK can use it as the result for Claude. The wrapping has two layers. First the string goes into the `Text` field of an `anthropic.BetaTextBlockParam`. A pointer to that block is then assigned to `OfText`, and the handler returns it with a `nil` error inside an `anthropic.BetaToolResultBlockParamContentUnion`.

```go
city := "Paris"
return anthropic.BetaToolResultBlockParamContentUnion{
    OfText: &anthropic.BetaTextBlockParam{
        Text: fmt.Sprintf("The weather in %s is sunny, 72°F", city),
    },
}, nil
```